An online coding school wants a cloud workspace for an AI agent that runs student exercises. The network should be limited, yet package managers and MCP servers need to be allowed. The school's Java setup job must provision it in code.

In Claude Managed Agents this workspace is an environment, created through the beta namespace of the Anthropic Java SDK. A cloud config wraps a limited-networking config with two allowances:

```java
var environment = client.beta().environments().create(EnvironmentCreateParams.builder()
    .name("my-dev-env")
    .config(BetaCloudConfigParams.builder()
        .networking(BetaLimitedNetworkParams.builder()
            .allowPackageManagers(true)
            .allowMcpServers(true)
            .build())
        .build())
    .build());
```

`BetaLimitedNetworkParams` selects limited networking, while `allowPackageManagers(true)` and `allowMcpServers(true)` permit package managers and MCP servers. All three builder classes come from `com.anthropic.models.beta.environments`. Where programmatic provisioning is not required, the recommended alternative is a version-controlled environment file synced with `ant apply`.